Claude Opus 4.8 reads prompts literally and explicitly. The tendency is particularly marked at lower levels of the effort parameter, the setting that trades capability for faster speed and lower cost. Two behaviors follow from it. The model does not silently generalize an instruction given for one item to another item, and it does not infer requests that you did not make.